**Q: My iPhone is plugged into my Mac. Can Claude Code Desktop tap around in my app on it, the way it does in the simulator pane?**

No. The iOS Simulator pane, a public beta feature of Claude Code Desktop on macOS, streams your app running in Apple's iOS Simulator next to the conversation, and Claude drives simulated devices only. A physical iPhone or iPad is outside its control. When the pane refers to a "device", it means a simulated one, which you manage in Device Hub on Xcode 27 or under **Window > Devices and Simulators** on Xcode 26 and earlier. For a test on real hardware, run the app on the phone from Xcode yourself and tell Claude what happens or attach a screenshot.